Product designers are sometimes told that AI assistants belong to the programmers, and one designer at a travel company wants an example that includes people in her role. T-Mobile's launch of T-Mix, an offering that lets customers personalize wireless plans and choose benefits, provides one. According to Anthropic's December 17, 2026 article, Claude helped T-Mobile's product and design teams review requirements and shape the experience. It also helped engineers write, change, test, and refine the code. The article did not credit Claude alone: these capabilities, combined with T-Mobile's modernized technology and engineering expertise, helped make an ambitious launch possible in months. The designer can therefore point to two concrete tasks on her side of the work, reviewing requirements and shaping the experience.